**Switched models in Claude Code and the task list tools are gone. Fix?**

Task-tracking tools come by default on only some models. To have them on any model, set `CLAUDE_CODE_ENABLE_TODO_TOOLS` to `1`, which needs Claude Code v2.1.233 or later:

```bash
export CLAUDE_CODE_ENABLE_TODO_TOOLS=1
claude
```

Despite the word "todo" in its name, this variable doesn't decide which tools appear. That choice remains with `CLAUDE_CODE_ENABLE_TASKS`: leave it alone to get the Task tools (`TaskCreate`, `TaskUpdate`, `TaskGet`, and `TaskList`), or set it to `0` for the legacy `TodoWrite` tool. Use both variables together if you want `TodoWrite` on a model that has no task tracking by default.